**The llms.txt index for MCP TypeScript SDK v2**

`https://ts.sdk.modelcontextprotocol.io/v2/llms.txt` is the full documentation index for v2 of the Model Context Protocol (MCP) TypeScript SDK, the version published as `@modelcontextprotocol/server`. Anthropic's mcp-builder skill points to this address in its Node/TypeScript guide for SDK v2. That guide also notes that every documentation page is additionally served as markdown at its `.md` URL.